# Which tab of Plugins & skills does the job?

The **Plugins & skills** page in Claude **Organization settings** (Team and Enterprise plans) divides plugin administration for claude.ai and Cowork among several tabs. Choose the tab by the task in front of you.

**To see what exists, set availability or add a plugin, use Inventory.** It puts the skills and plugins your organization governs into one table. That table covers items the organization uploaded or syncs from a marketplace, plugins from Anthropic's catalogs (Anthropic's default marketplaces), and items that members created for themselves or shared. In the layout that has a **Library** group, the **Plugins** page lists the same things.

**To manage where plugins come from, use Marketplaces.** It lists the repositories and catalogs that supply your plugins and shows the sync status of each. Go there to re-sync a marketplace, turn on automatic sync, or remove a source.

**To answer a member who wants to publish, use Requests.** Plugins and skills that members have asked to publish to the organization are listed there for approval or denial.

**To change what members can do on their own, use Policy.** Its switches govern whether members can create and add their own plugins and skills, share them with each other, and publish them to the organization. Two more switches are on this tab: **Skill and plugin security scanning**, and the one that turns plugins and skills off for everyone.

**To find an uploaded skill that isn't in the inventory, check Organization skills.** Skills the organization uploaded that haven't yet moved into **Inventory** are held there. The tab is present only while such skills exist.